Claude Platform on AWS and Claude Models on Google Cloud (Anthropic managed) treat memory store beta headers just as the Claude API does. A memory store is the beta Claude Managed Agents feature through which an agent keeps preferences, conventions and context across sessions. On both platforms a store call needs `agent-memory-2026-07-22`, and it is rejected with a 400 error if `managed-agents-2026-04-01` is sent alongside it. Amazon Bedrock is not part of this group, because its memory store requests use `managed-agents-2026-04-01`.